**Q: Customers use different words for the same thing in our product. How does the /kb-article skill handle that?**

The `/kb-article` skill in Anthropic's customer-support plugin drafts knowledge base articles, and its keyword optimization guidance addresses this in three ways. First, the article should include common synonyms. The skill's examples are "delete/remove", "dashboard/home page" and "export/download". Second, the overview, which is the short opening that says what the article covers, should add alternate phrasings that address the same issue from different angles. Third, the article should be tagged with product areas, with a category and tags that match how customers think about the product.